Three regular expressions and a retry loop sit between Claude and the database of a youth soccer league's scheduling site. Coaches send match reports as free text, and the developer wrote that cleanup code to dig the home team, away team and score out of each reply.

Structured outputs on Claude Platform replace the workaround. The developer sends a JSON schema along with the request, and Claude's response follows that schema. The feature is stable and works on supported models such as `claude-opus-5-6`. In the Anthropic Python SDK, a Pydantic class can describe the shape:

```python
import anthropic
from pydantic import BaseModel


class MatchResult(BaseModel):
    home_team: str
    away_team: str
    score: str


client = anthropic.Anthropic()
report = "Falcons beat the visiting Otters 3-1."

response = client.messages.parse(
    model="claude-opus-5-6",
    max_tokens=4096,
    output_format=MatchResult,
    messages=[{"role": "user", "content": f"Extract the result from: {report}"}],
)
print(response.parsed_output)
```